`allowed_domains` is placed directly on the tool object of a Claude API server tool that accesses the web, and so is its counterpart `blocked_domains`:

```json
{
  "type": "web_search_20250305",
  "name": "web_search",
  "allowed_domains": ["example.com", "docs.python.org"]
}
```

Together these fields are how you control which domains Claude can reach, but a single request may use just one of them. When your organization has an allowed list in the Claude Console, every entry in the request's `allowed_domains` has to fall within that list. An entry outside it triggers a validation error.